A medical reviewer finds a sentence holding an enrollment count, a completion date and an opinion about launch timing, with a single link at the end. He cannot tell which parts the linked document actually supports.

Anthropic's asset-comps writing style guide (in the anthropics/life-sciences GitHub repository) addresses this with a rule called "one claim per link". Every number, date or status carries the link of the document that states it, and the linked words go no further than that document does. When one sentence combines facts from several documents, each fact is linked separately.

The writer's own inferences and calculations are written as the writer's own, with phrases such as "this implies…" or "by our arithmetic…". They sit outside the link, and they are not placed straight after it.